**Does stored data pass through your cloud's key service?**

A developer at a video subtitling company is sizing cloud infrastructure. The team wants to hold its own encryption key for data stored on Claude Platform, and he has added a budget line for large files flowing through the key service.

He can drop that line. With customer-managed encryption keys (CMEK), stored data never goes to the key management service (KMS). Anthropic encrypts the data with data keys, and the team's key wraps (encrypts) and unwraps those data keys. Only data keys cross between Anthropic and the team's cloud.

The parts are split this way:

- At Anthropic: the data keys and the stored data.
- In the team's cloud: the key in the KMS, and the audit log.

The team's key never leaves the KMS, and Anthropic keeps no copy of it.